**I assumed the Claude API always breaks documents into sentences before citing. If I put three sentences in one block of a custom content document, can Claude cite just the second?**

No. Sentence chunking applies to plain text and PDF documents. A custom content document, meaning one whose `source` has `"type": "content"` and a list of blocks, gets no additional splitting from the API. Every text block you supply counts as exactly one chunk, and a chunk is the smallest thing Claude can cite. A block holding three sentences is therefore cited as a whole. If the second sentence needs to be citable separately, place it in a text block of its own when you build the list.